**Creating the agent and starting the Linear bridge server**

Two things get the Linear × Claude Managed Agents bridge running: provisioned resources and a server. The server starts with `bun run dev`. Its code in `src/resources.ts` reads the agent and environment IDs from `claude-lock.json`. Those IDs are written when the resources are created from `agents/linear-assistant.md` and `environments/linear-assistant.yaml`, and later edits to these files are pushed onto the same resources on a re-run. With ant 2.0 or later, the command that does this from the quickstart directory is:

```bash
ant apply --yes agents environments
```